**Q: I'm a postdoc drowning in papers, and my analyses keep spanning several databases at once. Is the ToolUniverse integration for Claude meant for academics like me?**

Yes, research scientists and academics are one of the groups it is intended for. You can use it to automate literature reviews, to perform complex analyses across multiple databases, and to speed up hypothesis generation. It also helps scale research capabilities to emerging experimental and AI-human collaboration platforms. The integration gives Claude more than 600 vetted scientific tools, including literature sources such as PubMed and Europe PMC and databases such as UniProt and Ensembl. You get it as a desktop extension in the Claude Desktop App.